**Post-incident review: a new MCP tunnel server certificate every night**

*A fictional review for a team running MCP tunnels, a research preview feature of Claude Platform, on Docker Compose.*

**What was seen.** The server certificate, which the tunnel proxy presents during inner TLS, changed every morning. Each copy was valid for another 90 days, so nothing was near expiry.

**Background.** A Compose operator launches the setup component with `docker compose run --rm setup <subcommand>`. A Helm operator would rely on the chart's hooks and CronJobs instead. This team had scheduled the renewal itself:

```bash
docker compose run --rm setup renew-cert --output dir:/data
```

**Cause.** The job left out `--renew-before`. That flag defaults to `0`, which means "always renew", so each nightly run issued a certificate. The 90-day lifetime came from another default: `--cert-duration` is `2160h` unless overridden, in `renew-cert` and in `init` alike.

**What was not affected.** `setup renew-cert` signs with the CA that is already stored and calls no API. Generating and registering a CA and retrieving the tunnel token are jobs of `setup init`, which the schedule never ran.

**Fix.** The team added a threshold:

```bash
docker compose run --rm setup renew-cert --output dir:/data --renew-before=720h
```

Given a duration, the command skips renewal whenever the current certificate has more than that much validity left. Since 720 hours equals 30 days, the nightly job now does nothing while over 30 days remain and renews once the certificate drops to that margin. With a 90-day certificate, that works out to a replacement roughly every 60 days.